Biomni uses Claude through a generalist agent architecture, and one part of that architecture is unified environment access. Through it, the biomedical research agent connects to 150 tools, 59 databases and 106 software packages. These resources were curated from more than 2,500 papers, according to Anthropic's customer case study on Biomni.